A contributor writing a pull request for the Anthropic Ruby SDK adds a doc comment stating that the server refuses a certain parameter, based on something he read in a bug report. Before asking for review, he wonders whether that is good enough. CLAUDE.md in `anthropics/anthropic-sdk-ruby` lists unverified claims about the API as a common mistake. Doc comments, error messages and PR text that say "the API rejects X" or "model Y requires Z" are to be checked against the official Claude API docs, not against a third-party page or a bug report. The rule covers all three kinds of text, so it applies to the wording of an error the SDK raises and to his PR description as much as to the comment. He opens the official Claude API docs and checks the statement there.